Helen, a magazine copy editor, already has a proof of a feature article showing on her screen and now wants Claude to start marking it up. She wonders whether the file has to be loaded a second time.

It does not. She is using the PDF Viewer plugin from Anthropic's GitHub repository anthropics/knowledge-work-plugins, and the first step of its `/pdf-viewer:annotate` command, called Open, covers both cases. For a document that is not yet showing, Claude is told to open it with the `display_pdf` tool. For a document that is already open, Claude is told to use the existing `viewUUID`, the identifier of that open view. Since Helen's proof is already in the viewer, the command's instructions have Claude reuse its `viewUUID` and go on to the second step, Understand, where it reads the content.